A product lead at a travel company has used DataRobot to forecast bookings, but her new project is different. She wants an AI agent for customer requests, taken from first design through a simulated run to deployment, and she is unsure which help fits.

In the DataRobot Agent Skills plugin on the Claude marketplace, the matching skill is `datarobot-agent-assist`. It is meant for a user who wants to design, build, code, simulate, or deploy an AI agent to DataRobot. Its description draws an explicit boundary: the skill is for an agent, "not a predictive model". Her booking forecasts therefore fall outside it, while the customer agent falls inside.

The description also says to use the skill when the user mentions certain terms, including `agent_spec.md`, `dr-assist`, `datarobot-agent-assist`, dress rehearsal, and swarm. A request to design her agent and hold a dress rehearsal fits both the goal and the vocabulary.